**Q: Adding Claude Tag to our support tool. Invite it as a user? What permission level?**

Yes, invite it like a new teammate. In the tool's member or user settings, invite the email address you created for Claude, such as `claude@yourcompany.example.com`. Open the invitation from Claude's inbox and finish creating the account, password included. For permissions, choose the narrowest role that covers the work, and use read-only where the tool offers it.

If the tool offers service accounts, take that route instead of inviting the email address: create a service account in the tool's admin settings and scope it read-only or to the specific project. This applies to tools other than GitHub, which Claude Tag reaches through the Claude GitHub App.